Too many routes on one Claude Enterprise MCP tunnel produce an error from the tunnel client. To get back under the limit, delete routes or shift a share of them onto a different tunnel. Questions about the route limit itself go to your Anthropic account team. You can recognize the problem by the text `exceeds limit 100` in the tunnel client's log. A research preview tunnel has to be on release 3.0.0 or newer for these options to apply.